A guardrail policy that denies `Create*`, `Update*`, and `Delete*` on Claude Platform on AWS has a gap around customer-managed encryption key registrations. Adding a registration and removing one are authorized by IAM actions whose names fall outside all three patterns, so the deny does not stop them. Closing off every write under `/v1/organizations/external_keys` requires naming the actions: `RegisterKey` and `DisableKey`, which the wildcards miss, along with `UpdateKey`.